The data controls API, added in beta on November 24, 2026, configures storage and keys for Enterprise Frontier Safeguards (EFS), the Zero Data Retention offering for eligible organizations that use Claude's most capable models. It sets the Cloud Storage buckets and Cloud KMS keys that EFS uses for a project on Google Cloud's Agent Platform. Anthropic must approve the setting of a key or a bucket.